**Avoiding an off-by-one error when highlighting cited blocks**

Highlighting one block too many is the result of treating a citation's range as inclusive. In a Claude Messages API citation of type `search_result_location`, the range over the search result's `content` array includes its first index and stops before its last. Values of 0 and 1 select the first text block alone, and values of 1 and 2 select the second alone. The two numbers are never equal, because the end always exceeds the start. The 0-based beginning is `start_block_index`, and the exclusive limit is `end_block_index`.